A single extra slash can break a Zoom OAuth redirect: `/callback/` is treated as different from `/callback`. Using `http://` where `https://` is expected fails the same way, as does port `:3001` in place of `:3000`, because the redirect URI has to be an exact match. These differences produce error 4709, "Redirect URI mismatch". The zoom-oauth skill, which ships in the partner-built Zoom plugin for Claude in the anthropics/knowledge-work-plugins repository, ranks it as the number-one Zoom OAuth error.